A controller has sat through too many meetings where two people brought different figures for the same margin because they calculated it in different ways. Her company keeps its financial model in Cube, and she asks whether using Claude would add a third version of the numbers.

The Cube Software listing in the Claude marketplace connects Claude to Cube through the Cube MCP server, the component that supplies Claude with tools such as `get_chart_of_accounts` and `create_formula`. According to the listing, Claude works directly on the customer's governed Cube data. The stated consequence is that "every answer and every change uses the same definitions, models, and numbers your team already trusts."

The claim covers both reading and writing. By the listing's account, an answer about margin and a newly created formula both rest on the definitions that her finance team already maintains in Cube.